A pagination loop that sends `after_id` or `before_id` to the Claude Files API gets a 400 error when the request has no beta header. Such a list call returns `{ data, next_page }`; the next page comes from passing `next_page` as the `page` query parameter, and up to 100 `ids[]` can be requested as an alternative. Rewrite the loop around that cursor, or let the SDK auto-pagination helpers do it. The older cursors and the `{ data, has_more, first_id, last_id }` shape belong to the `files-api-2025-04-14` header.